Webhook listeners in a Zoom Rivet app should be registered before traffic arrives, which places them right after the module clients are instantiated with their auth/receiver options. Next, the client servers are started and each module's port is noted. Then `/zoom/events` is exposed for every active receiver endpoint, and API calls through `client.endpoints.*` come last. This sequence for `@zoom/rivet` is the lifecycle order given in the Rivet SDK 5-Minute Preflight Runbook, part of the partner-built Zoom plugin in Anthropic's `anthropics/knowledge-work-plugins` repository.